**I assumed that denying a connector request through the Claude API also stops people from asking for it again. Is that right?**

Not by default. The Deny Connector Request endpoint (`POST /v1/organizations/connector_requests/{directory_connector_id}/deny`) has an optional boolean body parameter, `block`, and it defaults to `false`. Left out, the call denies the members who are waiting but sets no block. Send `true` and the same call also sets a Connector Request Block on the connector, which is what keeps members from asking for it any more:

```json
{ "block": true }
```

This endpoint is part of the beta Connectors API for Claude Enterprise organizations, so the request needs `anthropic-beta: ce-connectors-2026-09-16`. Organizations with HIPAA readiness enabled can't use it.